An analyst at a California state department has been told to get AI licenses ordered through the statewide contract, but he doesn't know how much to request or which paperwork to fill out. Buying Claude through the Statewide IT Shared Services (SITeS) program, run by the California Department of Technology (CDT) under agreement STP-GENAI-26-ANTHROPIC, begins with two steps.

First, he submits a Contact Sales form so that Anthropic's public sector team can help right-size the order and answer product questions. Second, he completes Std. Form 20A, the Statewide Telecommunications/IT Order Request, whose electronic version is at cadtprod.service-now.com/ostp. On it he lists only the SKUs (product items) the department needs, taken from Exhibit B of the contract on pages 25–26. The finished form then goes to CDT.